**Common Areas scopes in the Zoom plugin's granular scopes reference**

`skills/oauth/references/granular-scopes.md` is a reference file in the partner-built Zoom plugin of the anthropics/knowledge-work-plugins repository. It maps Zoom API endpoints to the granular OAuth scopes they use. In its Zoom Phone table for Common Areas, every endpoint appears twice: once with a scope ending in `:admin` and once with a scope ending in `:master`. The endpoint "Add a common area", for instance, has these two rows:

```
phone:write:common_area:admin
phone:write:common_area:master
```